After three rounds of interviews, a software startup's founder worries that a formal offer will read coldly to the product designer he is eager to hire. The offer letter template in the job-post-builder skill of Anthropic's Small Business plugin builds a personal note into its first paragraph.

That paragraph begins "We are thrilled to offer you the position of" followed by the job title and company name. The next sentence starts "We were genuinely impressed by" and holds a placeholder for a brief, specific, warm note about the candidate. The template's own example reads "your approach to the product design challenge and your thoughtful questions about the team's roadmap". The sentence then closes by saying the company believes the candidate will be an outstanding addition to the team. The founder swaps in something he actually noticed during the interviews and keeps it short.